A data engineer, Wei, is designing a database table to hold copies of documents fetched from Claude projects. He needs to know which columns to create before he has made a single request.

The shape comes from the Compliance API's Get project document content endpoint, `GET /v1/compliance/apps/projects/documents/{document_id}`. Its response has five top-level fields: `id`, `content`, `created_at`, `filename` and `user`.

```json
{
  "id": "claude_proj_doc_01Qr8StUvWxYzAbCdEfGhJjK",
  "content": "# Design notes\n\n- Item one\n- Item two\n",
  "created_at": "2025-03-12T18:22:41.123456Z",
  "filename": "design-notes.txt",
  "user": {
    "id": "user_01WxYzAbCdEfGhJkMnPqRsTu",
    "email_address": "jane.doe@example.com"
  }
}
```

The first four are strings, so Wei can map each to a column. The fifth, `user`, describes the document's creator and is either an object or null, so the columns he derives from it must allow empty values.